`CLAUDE_RUNNER_CLAUDE_BIN` holds the absolute path to a Claude Code self-hosted runner's own Claude Code binary. The runner, which executes cloud sessions on your infrastructure (public beta on Team and Enterprise plans), sets it for wrapper scripts. A wrapper is started in place of the Claude Code binary each time the runner starts a session, including when the session resumes or is requeued. End the wrapper with this line, so signals and exit codes propagate correctly and no install path is hardcoded:

```bash
exec "$CLAUDE_RUNNER_CLAUDE_BIN" "$@"
```